A product manager at a company that sells security software keeps hearing the same request from customers: they use Claude Enterprise and want his platform to screen what goes into it. He needs to know whether his engineers can build that connection themselves.

They can, through inference hooks, Anthropic's inline data loss prevention (DLP) feature, announced on August 5, 2026 and available in beta for Claude Enterprise customers. Inference hooks runs on a webhook-based protocol with a documented schema, so a security vendor can build an integration against it. Claude Enterprise customers can then point their organization at the vendor's platform. In that arrangement, the platform is the security server: it receives the prompt and its surrounding context before the model starts generating and returns a verdict of allow or deny.